**Helping an agent fix its own mistake in an Agent Skill**

Imagine an agent filling a PDF form that maps a value to `signature_date`, a field the form does not contain. What lets it recover is a message that states the problem and shows the valid choices:

```text
Field 'signature_date' not found — available fields: customer_name, order_total, signature_date_signed
```

Output this detailed gives the agent what it needs to correct itself. Authors of Agent Skills should aim for such informative errors in their validation scripts, which check the agent's plan against a source of truth.